**Readable names and icons for tool calls in an activity feed**

A product designer complained that the activity feed in Mateo's sales assistant shows raw internal tool names that customers cannot read. Mateo, who builds on the Claude Agent SDK for TypeScript, maintains a table that maps those names to labels, and it falls behind each time someone adds an MCP (Model Context Protocol) server.

Version 0.3.179 added an optional `tool_use_meta` sidecar to assistant messages. A sidecar is extra data attached alongside the message. This one carries display-friendly names for tool calls, so SDK consumers can render human-readable labels instead of raw wire names. Version 0.3.181 added `tool_use_meta.icon_url`, populated from MCP server directory metadata.

Mateo renders the friendly name and the icon from `tool_use_meta` when they are present. Because the sidecar is optional, he falls back to the raw tool name for messages that lack it.